A new hire at a satellite-imagery firm receives a checklist: enable recording of Claude activity, then create a key in claude.ai. The team's Claude Console organization is linked to the firm's Claude Enterprise parent, and a teammate mentions that it accepted some extra enterprise terms earlier.

If those were the Enterprise Frontier Safeguards (EFS) and Enterprise Data Controls terms, the checklist does not apply. Accepting them turns on the Compliance API for the organization. A linked Claude Console organization that has accepted them skips the standard Compliance API setup steps and follows the separate guidance titled "Linked Claude Console organizations with Enterprise Frontier Safeguards."

The new hire should confirm the acceptance first. A linked Console organization without EFS is a different case: it has nothing to turn on in Claude Console and asks whoever manages the parent organization, or its account team.